**Where K-12 teachers can learn the basics of generative AI**

A teacher who wants to know what generative AI is, what sets it apart from other kinds of AI, what technology it rests on, and what it currently can and cannot do can cover all of that in one Claude Academy lesson. The video runs 12 minutes and explains at a high level how the technology works. The lesson is titled "AI capabilities and limitations," and it belongs to the course AI Fluency for K-12 Educators.